An engineer who belongs to two organizations in Claude logs in and meets a restricted account screen. He hasn't been told of any problem with his own account, and he can't tell whether he personally did something wrong or which workplace is affected.

This screen can appear for someone whose own Claude account is in good standing. When an organization the user belongs to has been paused because of unusual activity, Claude notes this at login. The restricted account screen lists each organization that is on hold, so the engineer can read it to learn whether one of his organizations or both have been paused.

A hold of this kind concerns the organization. To have Anthropic's Safeguards team take another look, he clicks "Request a review" on the organization that is affected.